**Decision Guide: Add Content, Reorganize, or Stop Pulling This Lever?**

You are iterating on a Claude-powered app against a fixed eval, editing one artifact (the content under tuning) round after round, and the score has flattened. Before writing anything more, read the failing transcripts and answer these questions.

**Did the model lack the fact entirely?** When the transcript shows it guessing or searching for information it was never given, the failure is an *artifact gap*. The content loop exists for exactly this case. Keep iterating.

**Was the fact present but never reached?** That is a *structural* failure. Two other tells point the same way: one review finding keeps reappearing from round to round, or a single dimension, such as a language or a provider, lags no matter which feature you target. More text that the model fails to reach will not help. Reorganize: merge duplicated facts into one table, break a monolithic file apart, or fix the routing.

**Do identical runs disagree as much as different rounds do?** Compare runs of unchanged code. If their pass/fail flips are as large as the delta between rounds, the cause is *variance* and this lever has hit the noise floor. Report the best result so far, then choose between raising reps (repeated runs of each case) and changing the target.

**Does the failure match nothing?** The remaining named causes are grader disagreement and harness/infra trouble. If those are ruled out as well, treat the mismatch as evidence. The artifact you are tuning might not be the bottleneck for that slice, so consider a different target and resist forcing a label onto the case.